**`client.beta.sessions.events.list` (Python)**

`client.beta.sessions.events.list` retrieves the events of a Claude Managed Agents session and is the Anthropic Python SDK's method for polling them. It sits in the beta namespace and takes the session's ID as `session_id`. The returned object exposes the events in `data`, and every event there has a `type` and an `id`.

```python
events = client.beta.sessions.events.list(
    session_id=session.id,
)
for event in events.data:
    print(f"{event.type}: {event.id}")
```